Define Outcomes is the part of Claude Managed Agents in which a developer specifies outcomes. It has three elements: the outcome definitions themselves, evaluation hooks, and the configuration of success criteria. The success criteria are configurable, so the developer sets them. Outcomes are a topic of their own within Claude Managed Agents, separate from agent setup, sessions and permission policies.